Her final write-up on a film recommendation bot needs before-and-after examples from the held-out cases, and there are none. To keep those cases from influencing prompt edits, the developer had told the runner to discard their transcripts.

Eval hill-climbing (`/claude-api hillclimb`), which changes a Claude-powered app and re-runs a fixed eval, protects held-out cases at a different point. Train cases are the ones read while iterating, and test cases are held out to measure the result. The wall between them is enforced at hand-off: the Analyze step, which reads failures and proposes the next change, is passed only the train files.

Test traces are still written to disk with the rest, at `vN/traces/<id>_rep<k>.json` in the round's directory, because the report and the final before/after pairs need them. The fix is to save every transcript and restrict what goes to Analyze.